**Hi! Our admin already made an incident-responders group in Claude Enterprise and gave me its ID. How do I drop the on-call person into it from Python, and what do I get back to log?**

Call `members.add` on the RBAC (role-based access control) groups resource in the Python SDK's beta namespace. Pass the group ID first and the member as `user_id`:

```python
client = anthropic.Anthropic()

member = client.beta.organization.rbac_groups.members.add(
    "rbac_group_01UvWxYzAbCdEfGhIjKlMn", user_id="user_01AbCdEfGh"
)

print(f"user_id: {member.user_id}")
print(f"rbac_group_id: {member.rbac_group_id}")
```

The result carries `user_id` and `rbac_group_id`, which you can log. Membership is meant to last for the incident only, so remove the person afterward with `DELETE /v1/organizations/rbac_groups/{rbac_group_id}/members/{user_id}`.